A job seeker consented to public release of his Anthropic research interview in October 2026, then changed his mind after it was published. He wanted every copy gone.

His session ran on Anthropic Interviewer, the research survey tool on consumer products such as Claude Free, Pro and Max. For sessions completed on or after September 29, 2026, a deletion request leads Anthropic to delete the transcript from its internal stores and, where the participant consented to public release, from its public repository. Rights such as deletion depend on where he lives, and Anthropic's Privacy Policy explains how to exercise them. Because he consented to release, Anthropic cannot guarantee that all copies are deleted. Other people may have accessed the transcript in the public repository and copied it between its release and its removal.